HIPAA-ready infrastructure (at added cost), custom data retention controls, a Compliance API for observability and monitoring, single sign-on with domain capture, an enhanced context window and more usage are the additions that Anthropic's life sciences page lists for Claude Enterprise. Organizations that need central billing and administration, single sign-on, Claude Code, file creation, life sciences plugins and skills, and life sciences guides and docs find these in Claude Team, whose features Enterprise also includes. Both plans are subject to usage limits.